Three hours into a documentation overhaul, a technical writer sees Claude ignoring the formatting rules listed at the bottom of her long style guide, although it followed them all morning. In between, the conversation was compacted.

Her style guide is a Claude Code skill, a `SKILL.md` file whose content is added to the conversation when it is invoked. After compaction, Claude Code can keep only the start of an invoked skill, so material near the end may no longer be there.

The immediate remedy is to invoke the skill again, which restores its full content:

```text
/style-guide
```

For future sessions, she reorders the file so that the most important instructions sit near the top of `SKILL.md`, and moves background notes and rarely needed examples further down.